# Memo template: asking the goal owner what to do next

When an eval hill-climb (repeated change-and-rerun rounds on a Claude-powered app against a fixed eval) reaches a decision point, the person who set the goal makes the call. This illustrative memo concerns an invoice-classification app, and the notes explain the reasoning behind each part.

> **Status.** Rounds six to eight scored 81, 82 and 83 percent, and their intervals all overlap. We read this as a plateau, so we categorized the remaining failures by root cause and made no further prompt edit.

*Note:* Estimates that drift upward inside overlapping intervals for several consecutive rounds are probably not progress. Categorization comes before another content change.

> **Budget.** One round remains under the stopping condition in our plan. One obvious idea is untried, so we are offering an extension.

*Note:* The stopping condition is checked at the end of every round, with the budget acting as a guide rather than a hard limit. An untried obvious idea, or a score that is still rising, justifies raising an extension instead of halting abruptly.

> **Option.** Accuracy has levelled off. Latency has not been targeted and has the most headroom. With your approval, we would point the analyzer at latency on condition that accuracy does not regress. If you consider the goal met, we will report the best variant so far.

*Note:* After the original goal plateaus, the next target is the untried guardrail metric or perf field with the most room, and earlier wins must hold. Permission comes first, since the owner may see the job as done. The loop ends once no metric has obvious room left.